A loop that keeps polling for work, dispatching it and executing tools until something cancels it is what an always-on worker for a self-hosted Claude Managed Agents sandbox runs. Such a sandbox executes the agent's tools on your infrastructure. The Anthropic SDK ships this loop ready-made as the `.run()` method of `EnvironmentWorker`, and Python code imports the class like this:

```python
from anthropic.lib.environments import EnvironmentWorker
```